`worktree.sparsePaths`, the Claude Code setting that chooses what a new git worktree checks out, takes directories and not individual files. Root-level files such as `package.json`, `tsconfig.base.json`, and lock files are always checked out next to the directories you list. Root-level directories are not. Include `.claude` in the list if you want the repository root's `.claude/settings.json` or `.claude/rules/` available inside the worktree.